**The "+" button under Projects in Claude Cowork**

Projects, in the left navigation panel of Claude Cowork, has a "+" button (or "New," if you see that instead) for creating a project, a workspace that groups related tasks. Clicking it presents three choices:

- "Start from scratch," which sets up a new folder with instructions and files
- "Import from project"
- "Use an existing folder"